**Get Cost Over Time (`GET /v1/organizations/analytics/cost_report`)**

Get Cost Over Time is a legacy Claude Enterprise report in the Claude API. It returns an organization's cost in USD, split into minute, hour or day buckets across a date range. Calling it takes a Claude Enterprise plan and an API key that has the `read:analytics` scope. A complete call looks like this:

```bash
curl -G https://api.anthropic.com/v1/organizations/analytics/cost_report \
    -H 'anthropic-version: 2026-10-21' \
    -H "Authorization: Bearer $ANTHROPIC_API_KEY" \
    -d 'starting_at=2026-09-01T00:00:00Z'
```

Because the endpoint is legacy, a new integration should call `GET /v1/organizations/analytics/cost` in the Usage and Cost Analytics API instead.